On data handling, interleaved thinking has two eligible statuses. This Claude feature, which lets the model reason between tool calls, is eligible for zero data retention, with restrictions that apply to Covered Models. It is also eligible for HIPAA readiness. The applicable endpoint is `/v1/messages`. Support is limited to select models, and each supported model has the feature either as available or in beta; Claude Opus 4.5 and Claude Haiku 4.5 are the beta models.